# Choosing an Entra ID sign-in flow for Claude Desktop on 3P with Microsoft Foundry

Claude Desktop on 3P (Claude Desktop set up for third-party inference) can sign each user in to Microsoft Foundry with a Microsoft Entra ID account. Every variant of this in-app sign-in needs `inferenceFoundryTenantId` and `inferenceFoundryClientId` in the managed configuration. A third key, `inferenceFoundryAuthFlow`, picks the flow. Device code is the default, so the key has to be set only for `browser` or `broker`.

| Flow | `inferenceFoundryAuthFlow` | What the user does | Device preparation |
| - | - | - | - |
| Device code | unset or `device-code` | Reads a short verification code in the app, enters it on the Microsoft sign-in page in the default browser, approves access | None |
| Browser | `browser` | Signs in and approves access in the default browser, sees a confirmation page, switches back to the app | None |
| Broker | `broker` | Selects or signs in to a work account in the operating system's native Microsoft account picker | Each device must meet the OS identity broker's platform requirements |

**Start with Conditional Access.** If your tenant has policies that require a compliant or managed device, or token protection, choose `broker`. The operating system's native Microsoft identity broker issues the token in that flow, so the sign-in satisfies those policies. The device-code and browser flows cannot satisfy them on their own.

**Otherwise, weigh the user experience.** Device code works with the flow key left unset but asks the user to type a code. The browser flow has no code to enter. The broker flow opens nothing in the browser at all: the account dialog closes, and the app closes its sign-in page.

**Count the preparation cost.** Only the broker flow places requirements on individual devices, so check your fleet against them before selecting it.